Meeting transcripts for a city council archive keep outgrowing what Claude Haiku 4.5 can take at once, so the developer splits them by hand. She wants more room while staying in the Haiku family.

Claude Haiku 5.5, the current Haiku model, raises both limits:

| | Claude Haiku 4.5 | Claude Haiku 5.5 |
| :-- | :-- | :-- |
| Context window | 200K tokens | 1M tokens |
| Max output (synchronous Messages API) | 64K | 128K |
| Input / output per million tokens | $1 / $5 | From $0.10 / $0.50 |
| Thinking | Extended | Adaptive |
| Default effort (Claude API) | Not supported | `medium` |
| Reliable knowledge cutoff | Feb 2025 | Jun 2026 |

Thinking changes with the move. Extended thinking is the manual `budget_tokens` mode, whereas adaptive thinking lets Claude Haiku 5.5 decide how much to think, steered by the effort parameter.